**Why does the Python line that encodes a PDF for Claude end in `.decode()`? Seems like it would undo the encoding.**

It doesn't reverse the base64 step; it gives you the encoded result as a string, which is what goes in the `data` field. Sending a local PDF inline for Claude API citations takes three chained operations: read the file's bytes, base64-encode them, and produce a string.

```python
pdf_base64 = base64.standard_b64encode(
    pathlib.Path("/path/to/document.pdf").read_bytes()
).decode()

source = {
    "type": "base64",
    "media_type": "application/pdf",
    "data": pdf_base64,
}
```

`read_bytes()` loads the file, `base64.standard_b64encode` encodes it, and `.decode()` finishes the job. That `source` belongs in a `document` block with `"citations": {"enabled": True}`. The PDF needs extractable text, since a scan without it can't be cited.